App Attest, the method that lets genuine installations of an iOS or macOS app call Claude without a bundled API key, is tied to a single host. It is available only when the app sends its requests to the Claude API at `api.anthropic.com`. The condition applies to apps built with the beta Claude for Foundation Models Swift package, which is how apps use App Attest.